**My Skill says it made a spreadsheet. Where is the actual file?**

*I asked Claude to build an Excel workbook through the Messages API with the `xlsx` Agent Skill. The reply says it's done, but I can't find any file bytes in the response.*

The response gives you an identifier for the file, and you fetch the content separately. Agent Skills are folders of instructions, scripts and resources that run in Claude's code execution environment. When one creates an Excel, PowerPoint, PDF or Word document, the Messages API response carries a `file_id` for every file that was produced. To get the real content, you must download it through the Files API using that ID. In the Python SDK the call is `client.files.download(file_id=file_id)`. After that you can save the file locally or process it however your application needs.